**Combining OAuth with API-only behavior in Zoom Rivet**

Some Zoom Rivet apps need the OAuth flow while otherwise behaving as API-only clients. Disabling the receiver with `disableReceiver: true` does not suit them, because OAuth flow behavior is disabled with it. The recommended route has two parts: keep a configuration that is compatible with the receiver, and relax webhook verification in the documented way. "Rivet Common Issues", the troubleshooting guide in the partner-built Zoom plugin's `rivet-sdk` skill, gives this recommendation under "API-only mode confusion".